**Are `actor` and `resolved_by` just user ID strings?**

*Q: I typed `actor` and `resolved_by` as plain strings in my client for the Claude API's Get Spend Limit Increase Request endpoint, figuring they'd hold a user ID. Is that right?*

They are objects in Anthropic's example response, so a plain string type won't match it. Both `actor` and `resolved_by` have the same shape there:

```json
{
  "deleted": true,
  "email_address": "email_address",
  "name": "name",
  "type": "user_actor",
  "user_id": "user_01WxYzAbCdEfGhJkMnPqRsTu"
}
```

The `type` is `"user_actor"` for each. The user ID you expected is nested inside as `user_id`, with a value such as `"user_01WxYzAbCdEfGhJkMnPqRsTu"`. Alongside it are `email_address`, `name`, and `deleted`, which is a boolean. Model both fields as objects and read `user_id` from within them.